`resized_w` and `resized_h` are the divisors for normalizing a pixel coordinate that Claude returned for an image the Claude API resized server-side. They come from `resized_size`, a Python helper in your application that computes the size Claude shrank the upload to, using the upload's dimensions and the called model's tier limits (`max_edge`, `max_tokens`).

```python
def to_relative_coordinates(x, y, original_width, original_height,
                            max_edge=1568, max_tokens=1568):
    resized_w, resized_h = resized_size(original_width, original_height, max_edge, max_tokens)
    return (x / resized_w, y / resized_h)
```

The 1568 values apply to the standard tier; high-resolution-tier models take `max_edge=2576` and `max_tokens=4784`.